# Review checklist for SQL moved between warehouses

Four checks can be drawn from the SQL dialect reference of the data-context-extractor skill, found in the data plugin of Anthropic's knowledge-work-plugins repository.

**What does a zero divisor produce?** BigQuery's `SAFE_DIVIDE(a, b)` gives NULL in place of an error. Snowflake's `DIV0(a, b)` gives 0, so the two functions are not equivalent; the reference describes `DIV0NULL(a, b)` as returning NULL. The pattern `a / NULLIF(b, 0)` is listed for PostgreSQL/Redshift, Databricks/Spark SQL and MySQL. Databricks also has `TRY_DIVIDE(a, b)`, and MySQL's other manual form is `IF(b = 0, NULL, a / b)`.

**Are the dates in the right order?** To count days between two dates, Snowflake names the unit, then the start, then the end: `DATEDIFF(DAY, start_date, end_date)`. BigQuery runs the other way, with `DATE_DIFF(end_date, start_date, DAY)`. Databricks and MySQL both write `DATEDIFF(end_date, start_date)`, and PostgreSQL/Redshift subtracts inside `DATE_PART('day', end_date - start_date)`.

**Does the nested-field syntax fit the dialect?** PostgreSQL/Redshift returns text from `json_col->>'field_name'` and JSON from `json_col->'field_name'`. MySQL's paths begin with `$.`, as in `col->>'$.field'` or `JSON_EXTRACT(col, '$.field')`. A colon reaches into Snowflake variants (`variant_col:field_name`) and Databricks JSON (`json_col:field_name`, with `GET_JSON_OBJECT()` as the alternative). For structs, columns made of named fields, BigQuery and Databricks write `struct_col.field_name`.

**Will the names match in letter case?** An unquoted Snowflake identifier is uppercase by default, and a name whose case matters needs double quotes, like `"Column_Name"`. For MySQL, check the operating system, because table names are case-sensitive on Linux but not on Windows.